**Q: I'm writing a sync script against the Claude API. My understanding is that if I add a tag value that's already on the key's list, I just get the existing value back as is. Correct?**

Yes. Add Project Tag Value, one of the Claude API's beta organization endpoints, adds a value to a tag key's list, and a value already on the list is returned unchanged:

```
POST /v1/organizations/apps/project_tag_keys/{project_tag_key_id}/values
```

One case needs care in your script. If the existing value is archived, posting it again does not bring it back; it stays archived. Check `archived_at` in the response to see whether that happened. An archived value has to be made active again in claude.ai's settings.